**`user_profile_id` and its spelling in each SDK**

`user_profile_id` is the field that names your customer when you register their own bucket for Enterprise Frontier Safeguards (EFS) with the Claude Platform Admin API. Set it to the customer's user profile ID in this call:

```
POST /v1/organizations/external_storage
```

Some SDK languages spell the field differently:

- Java: `userProfileId`
- PHP: `userProfileID`
- C# and Go: `UserProfileID`

Include it in the registration request, since the user profile can't be added afterward. Without it, other customers' data can end up in the bucket.